Turning a photo of a whiteboard into typed meeting notes calls for a model that reads images and writes text. Producing a new drawing of that whiteboard would call for image output, which is a different capability. The legacy model Claude Opus 4.6 covers the first job and not the second, since its inputs are text and images and its only output is text. On the Claude API, a request selects it with the model ID `claude-opus-4-6`.